# Worked example: adapting a cURL sample to a workspace-scoped Claude key

A developer holds a Developer API key scoped to one workspace and wants to try cURL samples from the Claude Platform docs. They begin by setting `ANTHROPIC_API_KEY` to the key.

The first sample sends `x-api-key`. It reads that variable, as SDK and CLI samples do, so it runs unchanged. Had the key been scoped to the organization, every Claude API sample would also have needed to name a workspace.

The second sample was written for CLI sign-in and sends `Authorization: Bearer $(ant auth print-credentials --access-token)`. The developer rewrites that as `Authorization: Bearer $ANTHROPIC_API_KEY`. They don't add `x-api-key` beside it: that header is the legacy alternative, and a direct HTTP request should use just one of the two. The result has this shape:

```http
POST /v1/messages
Authorization: Bearer YOUR_API_KEY
anthropic-version: 2026-10-21
content-type: application/json
```

Next they paste in a colleague's `anthropic-workspace-id` header, which names a different workspace. The API returns a 404 `not_found_error` with ``Workspace `<uuid>` not found.``, showing a UUID in place of the `wrkspc_` ID. Here the cause is that the key works only in another workspace. A nonexistent workspace gives the same error, as does an organization-scoped key whose owner can't access the workspace.

A workspace-scoped key needs no such header, so the developer removes it. Naming the key's own workspace would also have been acceptable.